**How Claude reaches a person's tools**

Someone who wants Claude to work with an outside tool has two routes to choose from. One route goes over the web, which suits a cloud service such as Slack or Notion, and it is called a remote connector. The other goes through the Claude Desktop app, which suits something on the person's own computer such as local files, and it is called a desktop extension.